A freelance developer named Tomás inherited an Android tutoring app in which one screen class draws the buttons, starts up the meeting library, authenticates and joins the call. He wants to know which of those jobs belong on the screen.

The Zoom plugin in Anthropic's knowledge-work-plugins repository separates them in its architecture for Zoom Meeting SDK Android apps. The app UI layer is a wrapper built as an Activity, a Fragment or Compose. The meeting orchestration layer is a state machine that covers four steps: init, auth, join and start.

For Tomás, this means the screen code remains a wrapper, while initializing, authenticating, joining and starting move into the orchestration state machine. The plugin's guide says that its layered split prevents the UI from owning auth and security logic and enables a deterministic retry policy when a join or start fails.